**Q: Someone on an MCP call starts talking about their profit margins. If I just stay quiet, am I in the clear?**

Silence does not satisfy the Model Context Protocol (MCP) Antitrust Policy. Margins are data that bear on prices, a prohibited topic in Project Meetings (project-related or sponsored meetings, conference calls and other forums). When a discussion appears to violate the policy or the antitrust laws, participants must protest against it. If the discussion continues anyway, they must leave the meeting. They must also insist that the protest be noted in the minutes. The trigger is a discussion that appears to be a violation, so you don't need to be certain before you object. Take any remaining antitrust questions about the call to your own counsel.